`@claude review` is the pull request comment with which a developer requests a review from Claude Code Review.

```
@claude review
```

The commenter needs write access to the repository. The command works on drafts and on pull requests from forks, both of which automatic reviews skip. Each review a developer requests this way is billed to the Claude organization.